**Q: I thought the egress allowlist was only for Web Fetch. Why does `curl` from the agent's shell fail against our own gateway?**

The list covers more than Web Fetch. In Claude Desktop on third-party (3P), `allowedEgressHosts` also governs other network activity inside the sandbox, such as `curl` or `pip install` from the agent's shell.

Claude Desktop's own connections for inference and telemetry export aren't checked against the list, which is why the app can work while a shell command to the same host fails. If a shell command or a Claude Code HTTP hook calls your gateway, your inference provider, your OTLP collector, or `api.anthropic.com`, add that host to `allowedEgressHosts`. On a Claude apps gateway, and before Claude Desktop 19.28495.0, use the key's earlier name, `coworkEgressAllowedHosts`.